`cma-server` is the default value of `metadata.user_id` in model calls from a self-hosted Claude Managed Agents server. All servers share this label, so it says nothing about which deployment, user, or session produced a call. Wherever the server sends the field, `inference.metadata.user_id` lets you substitute an identifier that you pick. Keep in mind that a model gateway or proxy forwarding a call to a different provider can take the field along.